**I assumed the PDF of the Train the Trainer workbook was the one people type into. Which version should I email to my colleagues?**

It's the other way around. For the learner workbook in Claude Academy's AI Fluency for pK-12 Train the Trainer kit, the HTML download is the fillable copy, and it is the one you can email to your learners or post for them. The PDF download is the printable version. So send or post the HTML file when colleagues will fill in the workbook on screen, and choose the PDF when you want to print copies and hand them out on paper.